**Four topics for claims in the asset-comps skill**

Findings about standard-of-care outcomes, unmet need, combinations or reasons for failure are tagged `soc_outcomes`, `unmet_need`, `combinations` or `failure_reason` by the asset-comps skill from the anthropics/life-sciences GitHub repository. The tag goes in a `topic` field and the finding itself in `claim`. Support is recorded in `source_url`, `source_type` and a word-for-word `quote`. Records of this kind make up the `landscape` list in the skill's `findings.json`.